So that an owner can tell a check actually ran, a Business Pulse report with no urgent messages still prints the sentence "No urgent threads detected." When there are items to raise, they take this form:

```markdown
- {{sender / source}} — {{one-line summary of what needs attention}}
```

Both the bullet format and the explicit all-clear line are instructions to Claude for the Watch List, found in the output template of business-pulse, a skill in Anthropic's Small Business plugin.